**Why an SSH host may still receive uploads from Claude Desktop on 3P**

If Claude Desktop on 3P (third-party deployments) keeps uploading its programs to SSH hosts after an administrator tried to stop it, check how the setting arrived. A value returned by a bootstrap server is ignored, there is no Admin Console option, and a device whose policy cannot be read may upload anyway. Device management (MDM) has to deliver it. Plan the rollout, because enabling or disabling it interrupts work, and placing it in Windows machine policy hides every user policy. The key in question is `sshHostProgramsPreinstalled`.